A cautious contract reviewer has fallen into forwarding every clause that differs from the company's standard wording, and her manager has started replying that she could have approved most of them herself.

The escalation-flagger skill in Anthropic's commercial-legal plugin, in the anthropics/claude-for-legal repository, draws the line she is missing. It tells Claude: "Don't escalate things that are actually fine." The test is the team's fallbacks, the alternative positions documented as acceptable in the practice profile at `~/.claude/plugins/config/claude-for-legal/commercial-legal/CLAUDE.md`. A term that sits within those fallbacks doesn't need to go up. When she describes such a clause after `/commercial-legal:escalation-flagger`, and it is not an always-escalate item and the contract value is within her threshold, the skill's matching steps end with the reviewer able to approve and no escalation needed.